**From nothing to running containers after `data/` is gone**

Neither `data/` nor a current backup survives on a Docker Compose host of a Claude Enterprise MCP tunnel. Start with an empty directory:

```bash
sudo install -d -m 0700 -o 65532 -g 65532 data
```

The connect token goes in next, with the stack still stopped, and the certificates follow. Both containers are then created again; skip that if the switch to a setup-added certificate authority (CA) already recreated them. A new connect token leaves one job for an Owner, revoking its predecessor. This sequence is called "Rebuild without a backup."